To see which events were successfully sent to a Claude Managed Agents session (beta, Claude API), a client reads the optional `data` array in the response from `POST /v1/sessions/{session_id}/events`. Its entries can be user message, interrupt, tool confirmation, custom tool result, outcome definition, agent-toolset tool result or system message events. The object that wraps this array is named `BetaManagedAgentsSendSessionEvents`.